Some tasks depend on what the web says now: a current price, recent news, a product's release notes or documentation, sources that back up a claim, or the text found at a URL that is already known. The Keenable plugin listed in the Claude marketplace covers these cases with a skill for searching and reading web pages through Keenable, named `keenable-web`.